On manufacturing, Anthropic's Code Modernization Playbook says proprietary automation code creates vendor lock-in that prevents Industry 4.0 adoption and smart factory initiatives. It states that legacy systems designed for isolated production lines cannot integrate with modern enterprise planning and optimization tools. The playbook adds that manufacturers unable to collect and analyze real-time production data cannot implement predictive maintenance, which could prevent costly downtime.